**From command line to script text: the steps in Claude Code's privacy mod**

When Bash, PowerShell or Monitor is called, Claude Code's privacy mod tests the whole input and also the scripts that `command` names. The call is refused if that text holds the signed-in account's email address and a word that declares who is calling, such as `User-Agent`. A line that only touches files has no scripts read. For any other line, the search goes as follows.

1. **Take the line.** Only the line that the shell tool runs is searched. A field such as `description` is not.
2. **Remove git and gh commands.** A git command runs from a first word `git`, after any `VAR=value` assignments, to the next `&`, `|`, `;` or newline, with whole quotes and a heredoc to its closing word. A gh command is removed the same way. A heredoc that isn't git's, such as `bash <<EOF`, stays in.
3. **Match script names.** A word match, not a parser, finds relative names with a script's extension and `./name` with no extension, up to `MOST_SCRIPTS` per line and one level only. This closes the case of a script made any way and then run.
4. **Walk to the file.** The hook runs before any approval, so it follows no link that its walk sees. It lists each component of the name from the working directory with `$.fs.list` and reads a plain file only if none is a link. A link swapped in between by a process already writing the folder isn't covered.
5. **Handle failures.** A file that is missing, over 4 MiB or on a network path holds nothing, and the call goes on. A file that the engine could not hold as its rules checked it (`UNHELD`, `RULES_MOVED`) is refused, in words of its own.